A platform engineer at a logistics company has inherited the team's Terraform code and wants a list of the Workspaces in the company's Anthropic organization, so that other configuration can refer to them without hand-copied values.

The Anthropic Terraform provider, which is in public beta and is installed from the source address `anthropics/anthropic`, has a data source for this: `anthropic_beta_workspaces`. It lists Workspaces and returns them in `items`, a read-only list of attributes. Every argument is optional, so an empty block is valid:

```hcl
data "anthropic_beta_workspaces" "listing" {}

output "workspaces" {
  value = data.anthropic_beta_workspaces.listing.items
}
```

When she needs to shape the result, six arguments are available: `betas`, `ids`, `include_archived`, `include_default`, `max_items` and `user_profile_ids`. Because the provider is beta pre-release software, later versions may bring breaking changes that require updates to her configuration.